Genealogy researchers spend hours with an agent that pieces together family trees, and the developer would like the conversation condensed well before the model's context fills up. The agent runs on a self-hosted Claude Managed Agents server.

The server already compacts a turn's history on its own, by default at about 90% of the model's context window. To move that point, use `compaction.triggers`. It gives, per model ID, the context size in tokens at which a turn on that model compacts:

```yaml
compaction:
  triggers:
    acme-sonnet: 120000
```

Two conditions apply. The number can't be lower than `50000`, and each model listed must support compaction. The setting has no environment variable, so it goes in the YAML settings file, followed by a restart of the servers.